**Having a shared Claude Code plugin load at every startup**

Someone who received a plugin's folder directly, rather than installing it from a marketplace catalog, may want it in every Claude Code session instead of just one. Claude Code can load it at each startup, provided their administrator has not blocked skills-directory plugins. The step is to move the whole plugin directory, with `.claude-plugin/plugin.json` still inside it, under `~/.claude/skills/`.